**Isn't it best practice to route every Claude API request through tools, even summaries and translations?**

No, those tasks don't call for tool use. When Claude can answer from its training alone, a tool round trip (Claude requests an operation, it runs, and the result returns to the conversation) isn't needed. Summarization, translation and general-knowledge questions all fall into that group. The same holds for one-shot Q&A without side effects: with nothing to run, a tool has no job. Tools belong where text alone falls short, for example when performing an action, fetching fresh data, enforcing an output shape or calling an existing system.